Which workspace receives the key matters in a Claude Platform organization that has legacy zero data retention (Legacy ZDR). If it is the default workspace, retention there can no longer be disabled, not even for requests sent by people who made no workspace choice. This follows from the general rule for customer-managed encryption keys (CMEK): data retention cannot be switched off in any workspace after a key has been attached to it.